Mei is writing a ticket for a colleague who will add live browser sharing to a university's admissions portal. She needs to list every field that goes inside the login token, along with its type.

For the Zoom Cobrowse SDK, those fields are the claims in the payload of a JWT (JSON Web Token). The Cobrowse authorization reference in the partner-built Zoom plugin, in Anthropic's knowledge-work-plugins repository, lists six:

| Claim | Type | Meaning |
|---|---|---|
| `user_id` | string | Unique user identifier |
| `app_key` | string | Your SDK Key |
| `role_type` | number | 1 = customer, 2 = agent |
| `user_name` | string | Display name |
| `iat` | number | Issued-at timestamp |
| `exp` | number | Expiration timestamp |

Three claims are strings and three are numbers. Mei notes in the ticket that `role_type` is the number 1 or 2, and that `app_key` holds the SDK Key. She copies the names exactly, because the reference says Cobrowse token validation is strict.